A tool call in the Claude API's beta Messages endpoint can come straight from the model or be generated by a server-side tool. The optional field that tells these cases apart is `caller`, accepted on both `tool_use` and `server_tool_use` blocks. An invocation by the model itself is `BetaDirectCaller`, whose only field is `type: "direct"`. One generated by a server-side tool is `BetaServerToolCaller`, typed `code_execution_20250825`, whose `tool_id` must fit `^srvtoolu_[a-zA-Z0-9_]+$`. `BetaServerToolCaller20260120`, typed `code_execution_20260120`, has a `tool_id` string as well.

```json
{"caller": {"type": "direct"}}
```